**Q: Nervous beginner question: if I put a huge number in `max_tokens` on the Claude API, am I charged for all of it?**

No. You pay for the tokens that are generated, not for the size of the cap. A short reply under a large `max_tokens` is billed as a short reply, so there is no saving in keeping the number small just in case.

For agentic work, set `max_tokens` to 64,000. Go to 128,000, the maximum, when having even one attempt cut off would be costly. With responses that large, use streaming. If a response still comes back with `stop_reason: max_tokens`, handle it as a failure, and when you want a lower bill, reduce effort instead of the cap.